An IT administrator at a publishing house, Tomas, has been asked whether controls for an AI agent must be bolted on afterward or can arrive with the product. He would like a real example to look at.

Anthropic's on-demand webinar "Secure the Advantage: A CISO's Guide to Agentic AI" supplies one. Its speaker, Anthropic Deputy CISO Jason Clinton, uses Claude Cowork as one example of how governance primitives, meaning basic governance controls, can ship alongside the capabilities themselves. Four primitives are named:

- scoped access
- network egress controls
- SIEM-routed telemetry (telemetry sent to a security information and event management system)
- admin-paced rollout

Claude Cowork serves only as an illustration. Anthropic says the session goes beyond any single product and offers a working framework for agent governance.